# Worked Example: Two Local MCP Servers and a Debugging Pass

Suppose a developer adds two local Model Context Protocol (MCP) servers to a Claude Code plugin, one from an NPM package and one written in Python. Both use the stdio type, in which the server is a child process that talks over standard input and output.

```json
{
  "filesystem": {
    "command": "npx",
    "args": ["-y", "@modelcontextprotocol/server-filesystem", "/path"]
  },
  "python-server": {
    "command": "python",
    "args": ["-m", "my_mcp_server"],
    "env": {
      "PYTHONUNBUFFERED": "1"
    }
  }
}
```

The first entry runs the package through npx. The second starts the module `my_mcp_server` and sets `PYTHONUNBUFFERED`, as the plugin-dev plugin's mcp-integration reference advises for Python servers. Claude Code spawns each process from its `command` and `args`, trades JSON-RPC messages with it over stdin/stdout, keeps it running for the whole session and terminates it on exit.

**Case 1: `python-server` does not start.** Following the reference's checklist, the developer confirms that the `python` command exists and is executable, verifies file paths, checks permissions and reviews the logs from `claude --debug`.

**Case 2: it starts, but communication fails.** A different checklist applies here. The developer ensures that the server uses stdin and stdout correctly, looks through the code for stray print statements (console.log statements are the other kind the reference names), and verifies that messages follow the JSON-RPC format. A leftover print statement matters because stdout is the channel for MCP protocol messages.